# How to fix `tool_reference` blocks in async tool results

In the Claude Messages API, a tool call that returns `tool_reference` blocks accepts exactly one result. Async tools work differently: a call can get a running result (`status: "running"`) and then late results, which follow an earlier result of the same call. If a running or late result has a `tool_reference` block in `content`, even as its only block, the request fails with the 400 error ``a `tool_result` that holds a `tool_reference` block``.

1. **Find the result that has the blocks.** It's the call's first result, a progress update, or a late result that ends the call.
2. **For a first result,** let the tool finish and send one final result in its place. Include only the `tool_reference` blocks, because anything beside them causes the `cannot be mixed with other content` error.
3. **For a progress update,** delete the blocks. Delete the result too if nothing else is in it. Should the `user` message now be empty, skip the request and send the call's next result when it's ready.
4. **For a late result that ends the call,** delete the blocks but keep the result. If no `content` is left, add short text that says how the call ended.
5. **Decide whether Claude needs the blocks.** Whatever steps 3 and 4 remove never reaches Claude. When the blocks matter, turn that one call into an ordinary call instead: end the call, replace its first result with one final result containing only the blocks, and remove its late results. The wait tool remains in `tools`, and other calls can stay async.

Editing earlier messages this way invalidates the prompt cache from the first edited message on.